**Q: My understanding is that the openshell-policy tests mostly fake the prover, but CI still exercises the real one. Correct?**

Yes. The tests in `tests/` of Anthropic's openshell-policy quickstart use a stand-in for the prover, the solver that decides whether a sandbox policy stays inside its signed ceiling. They do run `../openshell/on-work.sh` for real, but against a stub `openshell`.

The exception is `test_real_prover.py`. It puts the shipped base policy and the demo ceiling through NVIDIA OpenShell's real `openshell-prover` whenever that program is on `PATH`, and in CI it is. On a machine without `openshell-prover` on `PATH`, that condition isn't met, and proofs in the test suite come from the stand-in.